**`MainDialogProc` in the Zoom plugin's Win32 example**

`MainDialogProc` is the dialog procedure in `main.cpp` of the Zoom plugin's Win32 pattern for the Zoom Video SDK. On `WM_INITDIALOG` it initializes the SDK and fills the device lists. On a `WM_COMMAND` for `IDC_START_VIDEO` it starts video, fetches the window handles of the two video panels with `GetDlgItem`, and passes them to the global manager `g_pSDKManager`:

```cpp
case WM_INITDIALOG:
    InitializeZoomSDK();
    PopulateDeviceLists(hDlg);
    return TRUE;
    
case WM_COMMAND:
    switch (LOWORD(wParam)) {
    case IDC_START_VIDEO:
        g_pSDKManager->StartVideo();
        
        HWND selfVideoHwnd = GetDlgItem(hDlg, IDC_SELF_VIDEO);
        g_pSDKManager->StartVideoPreview(selfVideoHwnd);
        
        HWND remoteVideoHwnd = GetDlgItem(hDlg, IDC_REMOTE_VIDEO);
        g_pSDKManager->SubscribeRemoteVideo(remoteVideoHwnd, "");
        break;
    }
```